An infrastructure engineer at a game studio routes Claude Desktop through a Claude apps gateway. He pasted a new desktop setting into a policy, restarted the gateway, and it never came back up.

The gateway's version is the first thing to check. For the two keys added in Claude Desktop v6.28899.2 (2026-11-19), `autoModeRules` (Auto mode rules) and the Beta key `sshHostSandboxUnavailable` (what happens when the sandbox cannot start on an SSH host), the place to set them on a Claude apps gateway was a policy's `desktop:` block, under exactly those names. Gateways before version 2.1.295 won't start with either key there. Later gateways start, warn that they can't check the key, and send it on as written.

He can remove the key to get the old gateway running again, upgrade it, and then put the key back. Since the gateway doesn't check the value, he should proofread it himself.